**`cache_control` is entry only in the toolset definition**

`cache_control` sets a prompt caching breakpoint. Within the definition of Claude's computer use toolset it has one valid home, the top level of the `computer_toolset_20260801` entry:

```json
{
  "type": "computer_toolset_20260801",
  "cache_control": { "type": "ephemeral" }
}
```

Breakpoints in the conversation follow a separate rule. A batch is a group of actions that Claude requests in one turn, and a breakpoint placed on any `tool_use` or `tool_result` block belonging to it takes effect at the end of that batch.